When a finance team adopting Claude wants onboarding tailored to it, training, and guidance on best practices, it is asking for help from experts with implementation. Those three things are how the expert implementation support in Claude for Financial Services is provided. They come as part of that offering's expanded services, beyond the ability to connect Claude to financial data tools.